**I put a TLS terminator in front of our self-hosted Agent Proxy, left the old certificate settings in as a fallback, and now the proxy won't start. Why?**

Those leftover settings are the cause. Once `SELF_HOSTED_AGENT_PROXY_TLS_TERMINATED_IN_FRONT=true` is set, Claude Code's self-hosted Agent Proxy (beta) has no listener certificate or key of its own, and it refuses to start when the variables that point at them are present. Remove both from the systemd unit on a VM, or from the pod spec in Kubernetes:

* `SELF_HOSTED_AGENT_PROXY_TLS_CERT_FILE`
* `SELF_HOSTED_AGENT_PROXY_TLS_KEY_FILE`

Then restart the proxy, or roll out the changed pod spec. If you edited the service file itself, run `sudo systemctl daemon-reload` before the restart.